**Running one prompt over a list without waiting in line**

Kwame, a product researcher, has a Python loop that sends the same summarizing instruction for each of a dozen interview notes. Each call waits for the one before it, though the notes are unrelated.

The parallelization sample in the Claude Cookbook notebook "Basic workflows" (Anthropic, December 19, 2024) processes multiple inputs concurrently with one prompt:

```python
from concurrent.futures import ThreadPoolExecutor
from util import llm_call

def parallel(prompt: str, inputs: list[str], n_workers: int = 3) -> list[str]:
    with ThreadPoolExecutor(max_workers=n_workers) as executor:
        futures = [executor.submit(llm_call, f"{prompt}\nInput: {x}") for x in inputs]
        return [f.result() for f in futures]
```

Every note `x` is appended to the shared prompt and submitted to a thread pool through the helper `llm_call`, which makes the model call. `n_workers` sets the pool size and defaults to 3. Kwame gets back a list of strings, one per note. This is concept code rather than production code.